`claude-plugins-official` is Anthropic's official Claude Code plugin marketplace. It doesn't take submissions through the developer portal at claude.ai/directory/manage. That portal is where authors submit to Anthropic's directory, the catalog that users browse on claude.ai and in Cowork to add plugins and connectors.